**How do I know a region is actually using my customer's bucket?**

Look for `type: "active"` in that region's entry under `storage.status`, in the response from the Claude API's beta endpoint `GET /v1/user_profiles/{user_profile_id}/providers/google/data_controls` (send `google-managed-data-controls-2026-09-01` in `anthropic-beta`). It returns a profile's keys and buckets for Claude on Google Cloud's Agent Platform. An active customer-owned storage status (`BetaGoogleManagedStorageRegionActive`) means the configured Cloud Storage bucket passed verification and the region is applying it. Besides `type`, the status object has three fields: `effective_bucket`, the bucket the region applies now; `failed_checks`, which lists any checks the latest reported daily verification failed; and `validated_at`.